**How did I hit my weekly limit in Claude Code when my session window hasn't even reset yet? I thought the session limit had to run out first.**

The two allowances aren't used up one after the other. On a subscription plan, Claude Code usage counts against the session allowance and the weekly allowance at the same time. A single burst of heavy activity, such as a large workflow fanout, can therefore exhaust the weekly allowance before the session window resets. When that happens you see a message like this:

```text
You've hit your weekly limit · resets Mon 12:00am
```

Claude Code blocks requests until that reset time. Switching models won't restore access, since the weekly limit is shared across all models.